Outreach that follows a prospect list handles inferred email addresses differently, and it depends on a truthful confidence label to know which ones they are. A bare line such as `Contact: dana.whitfield@ridgelinepg.com`, built from a naming pattern, hides that information. When Claude works out an address by matching the pattern of others at the company, it should therefore mark the confidence as "inferred" and add that the address is "not verified." This labeling rule belongs to the lead-finder skill of Anthropic's Small Business plugin.